**Pairing each HTTP vector with the text that produced it**

When several texts go to Voyage AI in one HTTP request, the caller has to know which returned vector belongs to which text. The Atlas Embedding and Reranking API labels each result with a number: 0 for the first input, 1 for the second. That label is the `index` field. It appears in every item of the `data` array, next to `"object": "embedding"` and the `embedding` array of floats. Around `data`, the JSON reply also carries `"object": "list"`, the `model` name (such as `voyage-4`) and a token count under `usage.total_tokens`.